Dana owns a roofing company and spends much of her day switching between a chat with Claude and the software that holds her customers and jobs. She wants to ask about the business in ordinary sentences and get answers from the company's own records.

Trussi AI is a plugin listed in the Claude marketplace that addresses this. It connects a Trussi roofing CRM (the customer relationship management system where a roofing business tracks its customers and jobs) to Claude. Once it is added through the listing's "Add to Claude" link, a team can find projects and customers, track the pipeline and schedules, pull dashboards and reports, and log updates without leaving the chat. Its listing describes the aim as letting a team "run the business in plain language."